**Is there an enabled/disabled flag for plugins?**

*I was about to send `enabled: true` to switch a plugin on for a group in Claude Enterprise.*

The Plugins API uses a four-value field here rather than a boolean. `installation_preference` takes `required`, `auto_install`, `available` or `not_available`. It is the only body field, and it is required, on `POST /v1/organizations/plugins/{plugin_id}/installation_settings/{target}`:

```json
{ "installation_preference": "auto_install" }
```

`{target}` is `organization` or a group's `rbac_group_` ID, the plugin must be organization-owned, and the Enterprise Admin API key needs `write:plugins`. The request creates the target's setting if none exists, changes the value if one does, and returns the setting. Sending the value that the target already holds changes nothing.